The thinking text visible in a Claude API response may not match the output token count, because that count covers Claude's full thinking rather than the text returned. What the developer reads in the `thinking` field can be a digest of the key ideas, produced by a separate model and never passed to the model that reasoned. This is the behavior of thinking blocks when `display` is set to `"summarized"`.